A developer at an elevator maintenance firm rolls out a vendor's Claude-based fault-report assistant. The vendor asked the firm to apply to Anthropic and sent a link, and the developer must script a screen-share for the admin who will do the clicking.

The link opens the Verification Portal, Anthropic's site for applying to programs. The admin needs the Organization Admin role in the company's Claude API organization and in each organization already linked to it, plus a work email address on the company's domain. The script has four actions, in this order:

1. Sign in to the company's Claude organization.
2. Click **Link profile**, which links the organization to the company's user profile at the vendor.
3. Open **Enterprise Frontier Safeguards** (EFS, in beta) from the programs offered and start the application.
4. Follow the prompts.

The link lasts about an hour, so the call starts with a fresh one.